While checking a Claude Enterprise MCP tunnel after a leak, a ferry operator's engineer runs the certificate authority (CA) fingerprint command on a staging install that connected to the tunnel last spring. It prints nothing, and he is tempted to leave that install off the list.

Empty output doesn't settle it, because the tunnel's proxy can use an old CA that the command doesn't print. With the Owner's help, the engineer adds the old fingerprint from the team's records in either of two cases. One: an install that has ever connected to this tunnel prints nothing, or prints a fingerprint that an Owner can't find under **Certificates**. That describes staging. Two: a CA replacement failed or is unfinished, or a CA was lost, and a proxy, including one on an added host, might still serve the old server certificate.